A visual designer has seen many apps whose night-time appearance was bolted on at the end, and she asks whether a specification for a coding agent can guard against that. The Canopy build plan in Anthropic's archived riv2025-long-horizon-coding-agent-demo repository makes it a success criterion: the dark theme of the Canopy project management app must be "fully polished (not an afterthought)". Her review can follow the other visual-design criteria too. The forest canopy palette must be applied consistently, in keeping with the plan's aim of a forest-inspired look that avoids typical AI-generated aesthetics. Spacing must be consistent on an 8px grid. Animations must run smoothly at 60fps. Every interactive element needs a visible focus state.